**MCP dialogs in the Claude Code VS Code extension, version 2.1.336**

The MCP (Model Context Protocol) dialogs in Claude Code's VS Code extension were improved three ways in version 2.1.336 (December 3, 2026). A plain command line pasted into the Command field was split. The sign-in for a claude.ai connector was changed to say how it ends. A server's page began showing that server's scope and address, and this third change applied in the extension's new look only.